Who actually runs the "unlock meeting room" function? At a coworking chain, the backend engineer assumed that the web app handled it, and the web developer assumed the reverse. Now every member who asks the agent to open a room gets no answer.

In Claude Managed Agents (beta), a custom tool in a session on a self-hosted sandbox can be served from either of two places: a worker, the process that claims and runs the session's work, or a client. Here neither one serves the tool, so the call does not return, and the session sits `idle` with a `requires_action` stop reason. The team fixes it by choosing an owner and having that worker or client serve the tool. Before changing code, they rule out the other cause of this symptom, which is a call that still needs their tool confirmation.